**Claude shared a file in Code without a prompt**

During a Code session in Auto mode, a developer has Claude share a build report through the built-in Microsoft 365 connector. No approval prompt appears, yet Claude asks before posting about it in Teams. She reports the difference as a bug.

It is intended. Claude Desktop v20.12914.0 (2026-12-31) changed the built-in Microsoft 365 connector for third-party (3P) deployments. In Code, most tools that write, such as those that share or delete files, don't ask in the Bypass permissions mode. They also don't ask in Auto mode if Claude's safety check passes. Sending mail, Teams posts, and calendar changes still ask.

If her team wants the prompts back for sharing or deleting files, the administrator sets those tools to `ask` in `toolPolicy`.